**The `ofid_` reference ID on claude.ai**

An `ofid_` value is the reference ID that claude.ai provides when connecting to or signing in to a Model Context Protocol (MCP) connector fails. It appears in both the error message and the page URL, for example:

```text
.../customize/connectors?step=start_error&flow_id=ofid_d32594c73257a651
```

To collect it, a connector developer reproduces the failure and copies the `ofid_` value from the error URL. This is the last step of the connector diagnostic checklist.